After a retrospective, Amara volunteered to turn her team's list of review preferences into something the automated reviewer would follow. Her team uses Code Review, the Claude Code feature that reviews pull requests, and she wants to know where the list goes and whether anything else has to change in the repository.

The list belongs in `REVIEW.md`, the file of instructions that apply to reviews alone. The setup has three steps, in this order:

1. Add `REVIEW.md` at the repository root.
2. Merge it.
3. Protect the default branch.

Amara shouldn't treat the third step as optional tidying. Some `REVIEW.md` instructions work only when they come from the root file on a protected default branch, so skipping it can leave part of her list without effect.